Earlier today Nadia, a QA engineer, told Claude Code it could run her test commands for the rest of the session. She then copied the conversation into a second terminal to try another fix, and Claude Code asked for the same approvals again. Last week a copy had not asked.

The difference lies in how she branched. `/branch`, run inside a session, copies the transcript as far as the moment of the command and points the already running Claude Code process at the copy. The process is the same one, so "Allow for this session" permission grants remain in force.

Today she used the command-line route:

```bash
claude --continue --fork-session
```

`--fork-session` here started a separate process, which has none of those grants, so she has to approve them again. When keeping existing grants matters, Nadia should use `/branch` from within the session.